Public agencies often run essential services on decades-old systems, and a firsthand account of updating one such system with Claude is offered in an on-demand Anthropic webinar. The account covers the modernization itself, what the team learned, and how other government teams can approach it securely. Chris Tonjes, who serves as Chief Information Officer at the DC Department of Employment Services, is the government technology leader among the featured speakers. The webinar is titled "Best Practices for Government: IT Modernization with Claude."